**The Wordpress MCP plugin and its content component**

Wordpress MCP is a plugin listed in the Claude marketplace on claude.com. Its listing gives its purpose in one line: "Manage WordPress sites through the WordPress MCP Adapter — content, admin, WooCommerce, and more". The WordPress MCP Adapter, which the listing sometimes shortens to "MCP Adapter", is the route through which the plugin works with a site. The listing page carries an "Add to Claude" link.

Three components come with the plugin, and they line up with the three areas named in that line. The administration area belongs to wp-admin, the content area to wp-content and the WooCommerce area to wp-woocommerce. Each component has a short description that states what it does and then quotes the kinds of user request that call for it.

The content component shows the pattern. According to the listing, wp-content manages WordPress content through the MCP Adapter, and it is the one to use when the user asks to do any of the following:

- "create a post"
- "edit a page"
- "publish content"
- "update my WordPress site"
- "draft a blog post"
- "manage media"

These phrases cover new writing, in creating a post or drafting a blog post, as well as changes to existing material, in editing a page. They also reach publication and media. One phrase is broader than the rest: "update my WordPress site" names no post or page, yet the listing places it under wp-content.